**The served version changed, but the pin flag did not**

You notice that members of a Claude Enterprise organization have a new plugin version that no one selected, yet the Plugins API still shows `served_version_pinned: true`. This can follow an administrator's save in claude.ai when the newest version beforehand was the served one or one waiting for its scan. Had a different version been newest, such as an unserved API upload, the save would have been stored until someone chose it. Both outcomes belong to a pin last set in claude.ai.